The `paths` field of a Claude Code skill holds file patterns that affect when the skill activates. If such a skill doesn't activate, confirm that the patterns are relative to your primary working directory and that the files Claude reads, edits, or writes are inside that directory. Compare against Claude's current directory instead in three cases: a subagent from the Agent tool or from a workflow works on the files; you're outside a Git repository; or Claude ran `cd` into a directory you added outside the primary one, or into a nested repository or worktree.